A finance-minded support director asks an obvious question before approving a project to classify every ticket her team has ever closed: if Claude has to read each ticket itself, won't the job be slow and costly?

With the Rippit plugin, Claude does not pull each record into the conversation. Bulk analysis runs inside Rippit rather than in Claude's context window, the space holding the text Claude is working with in a conversation. Claude describes the task one time, and Rippit applies that description to every record in the dataset. Rippit's marketplace listing says this division of labor keeps large jobs fast and affordable. For the director's project, Claude would state the classification instructions once, and Rippit would carry them out across the whole ticket history.